The claude-md-improver skill's update guidelines, in Anthropic's CLAUDE.md Management plugin, favor a concise line over a verbose explanation in a CLAUDE.md file. Their bad example is a paragraph that stops to explain that JSON Web Tokens (JWT) are an open standard (RFC 7519) before reaching the project's own choice of algorithm. Their good example replaces it with one line:

```markdown
Auth: JWT with HS256, tokens in `Authorization: Bearer <token>` header.
```